A developer who sends one Claude API request and finds that multiple web searches or code executions happened before the reply arrived is seeing the server-side loop. The cycle of searching, reading what came back and choosing whether to search again took place on Anthropic's infrastructure, with no involvement from the developer's code. This behavior belongs to server-executed tools, the category that Anthropic runs itself, such as `web_search` and `code_execution`. Client-executed tools differ, because the application has to drive their loop.